**Should my health check page someone when a transparency log call returns `Not found`?**

*We treat a bare 404 from the Compliance API as "credentials are broken".*

That reading is unreliable for the transparency log endpoints. A valid key can receive the bare 404 `Not found` from them when there is no log that this key can read, so the response does not necessarily point to a bad credential.

The general causes still apply: the same body comes back when the key is missing, is of a type the Compliance API doesn't accept, or the path does not exist. For catching dead keys, watch for 401 Unauthorized, which every endpoint returns when a Compliance Access Key or Console Admin API key does not authenticate.